**Adding to an RBAC group and checking who is in it**

One path, /v1/organizations/rbac_groups/{rbac_group_id}/members, serves two jobs for an RBAC (role-based access control) group. A POST adds a member and produces an `RBACGroupMember`, and a GET shows the membership as a `SyncPageCursor[RBACGroupMember]`. Python code using the Anthropic SDK performs the POST with `client.organization.rbac_groups.members.add(rbac_group_id, **params)` and the GET with `client.organization.rbac_groups.members.list(rbac_group_id, **params)`.

```python
members_api = client.organization.rbac_groups.members
added = members_api.add(rbac_group_id, **params)   # POST
listed = members_api.list(rbac_group_id)           # GET
```